**A three-point gain that may be drift**

A candidate edit to a Claude-powered app scores three points above a baseline measured on an earlier day. That gap could be drift, because unchanged code often moves a few points from one measurement day to another. Whenever time or an environment change stands between baseline and round, score the app without the edit alongside the candidate and gate on that result. Any stochastic build between the edited lever and the score has to be repeated too. Eval hill-climbing calls this run the no-change control.